**Our CRM needs the name, email, plan and demo flag from each inbound lead. What would Claude give my TypeScript code for something like that?**

An object with those four fields, if you use structured outputs. Describe the fields in Zod, wrap the schema in `zodOutputFormat()`, and call `client.messages.parse()` from the Claude TypeScript SDK:

```typescript
import { z } from "zod";
import { zodOutputFormat } from "@anthropic-ai/sdk/helpers/zod";

const ContactInfoSchema = z.object({
  name: z.string(),
  email: z.string(),
  plan_interest: z.string(),
  demo_requested: z.boolean()
});

const client = new Anthropic();
const response = await client.messages.parse({
  model: "claude-opus-5-6",
  max_tokens: 1024,
  messages: [{
    role: "user",
    content: "Extract the key information from this email: John Smith (john@example.com) " +
      "is interested in our Enterprise plan and wants to schedule a demo for next Tuesday at 2pm."
  }],
  output_config: { format: zodOutputFormat(ContactInfoSchema) }
});
```

For this request to Claude Opus 5.6, `response.parsed_output` holds a validated object such as `{ name: 'John Smith', email: 'john@example.com', plan_interest: 'Enterprise', demo_requested: true }`.